**Go: the struct changes along with the service**

Renaming only the service is not enough when a Go program that lists Claude models with a beta header adopts API version `2026-10-21`. This older call relies on a field that is gone from `ModelListParams`, as it is from `ModelGetParams`:

```go
page, err := client.Models.List(ctx, anthropic.ModelListParams{
	Betas: []anthropic.AnthropicBeta{beta},
})
```

Two identifiers must change while the slice stays the same. The service becomes `client.Beta.Models`, and the params struct becomes `anthropic.BetaModelListParams`.